**Q: New analyst question: if an analytics agent's answer ends with "raw table, freshness unknown," what is the reader supposed to do with that?**

Check the answer before passing it on. In Anthropic's internal setup for self-service analytics with Claude, described in June 2026, that line comes from the provenance footer, which every response carries to show the source tier, the freshness of the data and who owns the model. According to Anthropic's data team, a "raw table, freshness unknown" footer is a signal to verify before forwarding the answer upstream. The team also counts the footer among the few mitigations it has for silent failures, the cases where an answer is wrong but looks plausible and gets used without objection.